Claude Opus 5.5 has three effort results on the 463 problems of Anthropic's SWE-bench Pro subset whose reference solutions pass with no network access. Default effort solved 93.1% at $0.22 USD per solved task, `high` solved 95.5% at $0.30 USD, and `xhigh` solved 96.5% at $0.75 USD. At a similar pass rate it is cheaper per solved task than Claude Fable 5.2: the `xhigh` run was level with Fable 5.2 at `high` for a little over half the cost.